Chronograph, which uses Claude Enterprise, lets its non-technical teams build real-time dashboards themselves. They do so through Claude Artifacts and shared prompts that understand business systems and data relationships, which, per Anthropic's case study, eliminates bottlenecks at the Analytics team. The private equity analytics company also joined systems that used to be siloed: HubSpot, Notion, Gmail and Google Calendar now work together through Claude's Model Context Protocol (MCP) integrations.